The `build-mcp-app` skill, part of the `mcp-server-dev` plugin in the GitHub repository anthropics/claude-plugins-official, ships six reference files in its `references/` folder. The skill teaches how to build an MCP app, meaning an MCP server that also serves interactive UI widgets rendered inline in chat. Its reference files are:

- `iframe-sandbox.md`
- `widget-templates.md`
- `apps-sdk-messages.md`
- `payload-budgeting.md`
- `abuse-protection.md`
- `directory-checklist.md`

They hold detail that does not fit in the main `SKILL.md` instructions.